**Griffin31 plugin for Claude: if I hand it several recommendations to fix, does it push them all through in one batch?**

It is not described as working that way. The plugin's `remediate` skill remediates Griffin31 recommendations "one approved change at a time", so each change is approved and handled individually. Those changes are made in the customer's Microsoft admin portals. You can still name several items in a request: the skill's description says to use it when the engineer asks to fix, apply or remediate one or more recommendation keys. A request that covers multiple keys fits the skill, and the one-approved-change-at-a-time condition still applies.